A furniture retailer holds its own Google Cloud Storage bucket for a product-description generator. Its engineer copied a folder path of the form `<organization ID>/` while preparing reviewer access and asks the vendor to confirm it.

The path is missing a level. In a customer's own Cloud Storage bucket for Enterprise Frontier Safeguards (EFS) on Claude Platform, folders are under `<organization ID>/<user profile ID>/`, although other EFS pages show `<organization ID>/` alone. The user profile ID is the one set when the vendor connected the bucket.

The longer prefix applies in three places:

- The access that the retailer grants reviewers.
- The `safeguards-data/slab/` folder.
- The `review-responses/` folder, where Anthropic reads the retailer's responses to Safety Cases.

Vendors tell their customers this when they hand over the Terraform file and commands.